The Windows Meeting SDK deployment guide in the Zoom plugin, part of Anthropic's knowledge-work-plugins GitHub repository, gives three directory settings for a Visual Studio project. The guide is based on Zoom Windows Meeting SDK v6.7.2.26830. Each setting points at one folder of the SDK:

- Configuration Properties → General → Output Directory: `...\bin`
- Configuration Properties → VC++ Directories → Include Directories: `...\h`
- Configuration Properties → VC++ Directories → Library Directories: `...\lib`

The `h` folder holds header files, `lib` holds link libraries, and `bin` holds the runtime DLLs.